A bucket created for Enterprise Frontier Safeguards (EFS, beta) on Google Cloud keeps its original name and location, and that name has to be globally unique. Before a platform offering Claude to its end customers creates one, the hosting project needs `storage.googleapis.com`, `cloudkms.googleapis.com` and `iam.googleapis.com` switched on. The same goes for any project that will hold an encryption key. One command handles all three, repeated per project:

```bash
gcloud services enable \
  storage.googleapis.com cloudkms.googleapis.com iam.googleapis.com \
  --project=BUCKET_PROJECT_ID
```